When does a helper agent count as finished? A developer of a birdwatching trip-report tool asks this while writing a Python loop that follows the agent compiling species lists. The current workaround is to quit once the output looks long enough.

Claude Managed Agents (beta, header `managed-agents-2026-04-01`) sends an explicit signal. `session.thread_status_idle` is emitted when a session thread's turn completes and the thread goes idle, which makes it the exit condition for a read loop on a thread stream:

```python
with client.beta.sessions.threads.events.stream(
    child_thread.id,
    session_id=session.id,
    event_deltas=["agent.message"],
) as stream:
    for event in stream:
        if event.type == "session.thread_status_idle":
            break
```

Here `child_thread` is a thread with a non-null `parent_thread_id`. A similarly named event belongs to the other loop: the documented preview loop on the session-level stream, `client.beta.sessions.events.stream`, breaks on `session.status_idle` instead.